A connector usage response holds 100 results per page by default, and a caller can ask for anywhere from 1 to 1000. Further rows are fetched by sending back the cursor found in the previous response's `next_page` field; the cursor is opaque, not a page number. On the Claude API's beta Get Connector Usage endpoint, which needs a Claude Enterprise plan and a `read:analytics` key, the page size is `limit` and the cursor goes in `page`.

```
GET /v1/organizations/analytics/connectors?date=2026-03-02&limit=1000
```